When a small business owner notices a gap in a candidate's work history and asks about it, the acceptable route is an interview question and never a number in the ranking. That is the rule in Anthropic's hiring-screener skill, which ships in the small-business plugin. The skill has Claude tell the owner directly that a gap is unscorable and offer to write the question for them. It also bars Claude from being the one to bring the gap up in the first place.